A C# or Go developer creating a Claude Managed Agents (beta) session uses capitalized field names: `Agent` identifies the agent, and `InitialEvents` carries the events sent at creation. Someone working in Java or PHP supplies those events through `initialEvents`, with a lowercase first letter. All of these seeding names refer to the field that Python calls `initial_events`.